**Code review: a script that creates a Claude API federation issuer**

The script should register an external OIDC provider for workload identity federation. The submitted version sends an Admin API key and this body to `POST /v1/organizations/federation_issuers`:

```json
{
  "name": "Build_Cluster",
  "jwks": { "type": "explicit_url" },
  "max_jwt_lifetime_seconds": 259200
}
```

**Credential.** This endpoint refuses Admin API keys. The call needs an OAuth access token scoped `org:admin`, which comes from `ant auth login --scope org:admin` or from a workload identity federation rule.

**Missing field.** The body has two mandatory parameters, `name` and `issuer_url`, and the second is absent. The rest (`jwks`, `check_jti`, `max_jwt_lifetime_seconds`) are optional.

**Name format.** `Build_Cluster` has capitals and an underscore, while the slug allows only lowercase letters, digits and hyphens, with a length of 1 to 255 characters. Names are unique per organization, so the script should also handle HTTP 409, which a rerun with the same name returns.

**Key source.** `jwks` tells Anthropic how to obtain the signing keys. The `explicit_url` type needs a `url` for the fixed JWKS endpoint and may carry a `ca_cert_pem`. If the team prefers no network fetch, the `inline` type takes `keys`, an array with one or more JWK objects.

**Lifetime.** This value limits the gap between a token's `iat` and `exp` claims. The range is 1 to 176400 seconds (49 hours), so 259200 is too high. Leaving it out gives 3600. Tokens need both claims, and one that lacks `iat` is rejected.

The corrected body:

```json
{
  "issuer_url": "https://idp.example.com",
  "name": "build-cluster",
  "jwks": { "type": "explicit_url", "url": "https://idp.example.com/keys" },
  "max_jwt_lifetime_seconds": 7200
}
```